**My manager wants a number for the planning doc: what range of test inputs should version one of our Claude app's eval have, and why?**

Write down fifteen to a hundred inputs. The lower bound exists because, with fewer than fifteen, a single flaky case swings the score. The upper bound is about people: well past a hundred, the app's owner won't actually review every case, and that defeats the purpose of having them sign off on the set. The count isn't permanent, since you can grow the set later. One caveat belongs in the plan. If you already intend to hill-climb on the eval (repeated rounds of changing the app to raise the score), also size it against the improvement you hope to detect.